`more-gohighlevel-tools` is the skill in the Appointment Booking for GoHighLevel plugin, listed in the Claude marketplace, that works outside the calendar. It reads or changes any part of GoHighLevel other than appointments, and it shows everything MakeBox can do there. Its description says to use it when no other installed skill fits, "always before the first tool call."